**`unset`, `COMPOSE_FILE`, and `COMPOSE_PROJECT_NAME`**

These prepare the terminal for Compose commands, such as those that replace the server API key of self-hosted Claude Managed Agents:

```bash
unset ANTHROPIC_BASE_URL ANTHROPIC_API_KEY ANTHROPIC_AUTH_TOKEN
export COMPOSE_FILE=docker-compose.yml:docker-compose.egress.yml
```

Without the `unset`, Compose passes those values to your server, which uses them for model calls. `COMPOSE_FILE` is needed if your stack uses extra Compose files, and it must list every file, including `docker-compose.yml` and any `docker-compose.override.yml`. The value shown is an example. Export `COMPOSE_PROJECT_NAME` if the stack has a custom project name.